# Worked example: sizing a pooled group budget on Claude Enterprise

An Owner on a Claude Enterprise plan wants to give an eight-person design team a pooled group budget, a beta feature that provides one monthly amount shared by the whole group.

**Getting real numbers.** Starting amounts should come from last month's actual spend, not an estimate. In Analytics she filters the members table to the group and adds up the spend: $1,000. Sorting by spend puts the top spender in the first row at $300.

**Applying the rule of thumb.** About three times the group's spend gives a pooled budget of $3,000. About three times the top spender's spend gives a member monthly limit of $900. She does not use $375 ($3,000 divided by eight), because an equal split returns the team to one-person limits and loses the benefit of sharing. The $900 limit is a guard rail against unusually high use by one person.

**Entering them.** In Organization settings > Usage, on the "By group/tier" tab under Spend limits, she selects "Edit limits" from the group's menu. Under Pooled monthly budget she selects "Set amount" and adjusts the prefilled suggestion. Under Member monthly limit she types her value instead of clicking "Use," then clicks "Save." A member limit too low for the pool would have triggered a warning with an option to raise it.

**Adjusting.** At 50%, 75%, 95%, and 100% of the pool ($1,500, $2,250, $2,850 and $3,000), everyone with the Billing permission gets an email. If $2,250 is spent before the 20th of the month, she considers a 50% raise, to $4,500. If users keep asking for more under Review requests, she raises the member monthly limit.